**Comparison: insider threat programs for people and for AI models**

An insider threat program addresses the risk that someone inside a company acts outside the bounds of their role. Philip Martin, Uber's Chief Information Security Officer (CISO), argued that AI models need an equivalent. He made the case in a Perspectives interview that Anthropic published on October 13, 2026, about monitoring and observability for AI agents. Martin's team protects Uber's data and its riders, drivers and couriers, on a marketplace with over 40 million trips and delivery orders a day.

| | People | Frontier models |
|---|---|---|
| Status, per Martin | Every company already runs a program, and "nobody argues about that" | The equivalent capability is needed |
| Risk | Humans occasionally act outside the bounds of their role, for any number of reasons | Models may be directed to act outside the constraints expected of them |
| What follows | Companies accept sometimes onerous data retention and monitor things they would rather not | A program for models will be essential to rolling systems out safely and securely |

Martin offered this comparison when asked what he would tell leaders who hesitate over the monitoring that frontier models require. AI adoption, he said, is a business imperative that will bring real benefits. He added that the potential for harm is real, and that the stakes climb as models become more capable and take on more complex, autonomous work.

On where defenders should focus first, Martin chose real-time detection and intervention. The aim is to get as close as possible to the human typing a prompt into an agent harness and warn them, "You probably don't want to do that," or tell them that the tool the model is about to call, or the place it is about to connect to, is probably unwanted.